Roughly 150 tokens go by when instructions for Claude define the Portable Document Format, explain that text extraction needs a library, praise pdfplumber for ease of use and mention installing it using pip. About a third of that, near 50 tokens, does the job: the line "Use pdfplumber for text extraction:" followed by this Python snippet.

```python
import pdfplumber

with pdfplumber.open("file.pdf") as pdf:
    text = pdf.pages[0].extract_text()
```

The shorter form is the recommended style for an Agent Skill, because the background it drops is information Claude is assumed to hold.